Reading an app's information, user entitlements or a user's custom field values in the Zoom Marketplace App API is listed with two OAuth scopes apiece, one plain and one ending in `:admin`. The granular scopes reference in the Zoom plugin for Claude (anthropics/knowledge-work-plugins) gives the plain names as `marketplace:read:app`, `marketplace:read:list_user_entitlements` and `marketplace:read:custom_fields`. Generating a Zoom App Deeplink, fetching API call logs and listing apps each show a single `:admin` scope: `marketplace:write:app_deeplink:admin`, `marketplace:read:list_api_logs:admin` and `marketplace:read:list_apps:admin`.